# Reply to a colleague: "Does an empty feed cover our S3 bucket?"

You asked whether yesterday's empty query on Claude Platform shows that nobody at Anthropic looked at the data in our Amazon S3 bucket. It doesn't.

The query looked for `anthropic_access` events. Access Transparency puts one of these in the Compliance API Activity Feed each time a person at Anthropic views our data, provided the access falls within what Access Transparency covers. Had one turned up, we would have looked up its reason in the reason codes.

An empty result means that the feed shows no access by Anthropic personnel for covered data. Two limits apply to that reading.

The first is scope. The bucket is customer-owned storage under Enterprise Frontier Safeguards: Anthropic's systems write our Sealed Safety Data to it and read the data back to run automated safety monitoring. On Claude Platform, there is currently no Access Transparency record for data held in customer-owned storage, so the feed is silent about the bucket either way. To see what is recorded about Anthropic's calls to it, open AWS CloudTrail in our own AWS account.

The second is time. An event may show up as much as 2 business days after the access, so yesterday's result can't be final for the days just before it. Also remember that when Access Transparency first turns on for a workspace, it starts recording within 2 hours.

I suggest rerunning the query once 2 business days have passed and checking CloudTrail for the bucket.